# Troubleshooting video subscriptions in the Zoom Video SDK for Windows

The Windows Video SDK API reference in the partner-built Zoom plugin (GitHub repository anthropics/knowledge-work-plugins) gives three diagnostic tools for a video subscription that fails: a status struct, a table of error codes and a list of failure reasons.

**Check the status first.** `ZoomVideoSDKVideoStatus` holds two booleans. `isOn` is true when video is transmitting, and `hasSource` is true when a camera is available. Subscribing is safe when `isOn == true`. When `isOn == false`, the app should unsubscribe or skip that user. When `hasSource == false`, the user has no camera.

**Read the error code.**

| Code | Name | Common cause |
|---|---|---|
| 0 | Success | - |
| 1 | Wrong_Usage | Calling a method in the wrong state |
| 2 | Internal_Error | Video not ready, subscribing too early |
| 7 | Invalid_Parameter | NULL pointer, bad HWND (window handle) |
| 8 | Call_Too_Frequently | A `Sleep()` is needed between calls |

**Read the failure reason.** The `onVideoCanvasSubscribeFail` callback reports one of these values:

```cpp
enum ZoomVideoSDKSubscribeFailReason {
    ZoomVideoSDKSubscribeFailReason_None = 0,
    ZoomVideoSDKSubscribeFailReason_HasSubscribe1080POr720P = 1,
    ZoomVideoSDKSubscribeFailReason_HasSubscribeTwo720P = 2,
    ZoomVideoSDKSubscribeFailReason_HasSubscribeExceededLimit = 3,
    ZoomVideoSDKSubscribeFailReason_HasSubscribeTwoShare = 4,
    ZoomVideoSDKSubscribeFailReason_HasSubscribeVideo1080POr720PAndOneShare = 5,
    ZoomVideoSDKSubscribeFailReason_TooFrequentCall = 6
};
```

For value 6, `TooFrequentCall`, the plugin's reference prescribes adding `Sleep(200)` between subscribe calls.

The two numbered lists must be read separately, because the same number means different things in each. An error code of 2 is Internal_Error and points to a subscription made before the video was ready, while a failure reason of 2 is `HasSubscribeTwo720P`.